**`run_deploy` may win the race**

`run_deploy` takes the place of real deployment code in the Python client from the Claude Managed Agents (beta) async tools tutorial. Its only delay is a 2-second sleep:

```python
def run_deploy(tool_input: dict[str, object]) -> str:
    time.sleep(2)
    if "branch" not in tool_input:
        raise ValueError("branch is required")
    return "Deployed to staging."
```

The client runs it in a background thread and asks the agent for a release note draft in the meantime. With so short a wait, the function can return before the agent has written that draft.